An administrator who wants Claude Desktop on third-party (3P) to offer neither built-in web search nor URL retrieval lists both tools by name in the configuration:

```json
["WebSearch", "WebFetch"]
```

This array is the value of the `disabledBuiltinTools` key. Before relying on it, check how Web Fetch is set up. If fetches are routed through the organization's own MCP server, Web Fetch remains available even though `"WebFetch"` appears in the list.